Tomasz has just taken over as an Owner of a publishing house's Claude Enterprise organization. His predecessor left no notes. He has two questions about each security setting: what is it set to today, and should it be set differently?

Security Center, the page in Claude Enterprise that gathers an organization's security settings, addresses both. Each security control listed there shows its current value. Where one configuration is clearly better, the control also shows a recommended value. The recommendation carries that condition, so Tomasz should not expect to find one beside every control.

He opens Organization settings > Security posture on the web and compares current values with recommended ones where they appear. Anthropic describes the page as guidance based on its configuration best practices, not a certification or a guarantee of compliance with any law or standard.